The first request of each session in a hardware-datasheet assistant costs more than its developer predicted. The assistant runs on Claude Mythos 5.1 at a verified organization, and it keeps 400,000 tokens of datasheets in the prompt cache for reuse. The prediction multiplied those tokens by the base input price of $10 per million tokens (MTok) and arrived at $4.

Putting content into the cache is called a cache write, and it has its own prices on Claude Mythos 5.1, both above base input:

- 5-minute cache write: $12.50 / MTok, or $5 for these datasheets
- 1-hour cache write: $20 / MTok, or $8 for these datasheets

The estimate needs whichever line matches the cache duration that the assistant uses. Claude Mythos 5.1 is available only to organizations verified through Anthropic's verification programs.